The primary stream, meaning the event stream of the primary thread, gives a view of child threads in a multiagent Claude Managed Agents (beta) session, because child-thread transitions are cross-posted to it. There, `agent.thread_message_sent` shows that the agent the session runs sent a task or follow-up message to another agent. `agent.thread_message_received` shows that an agent sent a report or question to the agent the session runs.